The ap-processor skill in Anthropic's Small Business plugin does not count items from a Ramp or Expensify feed as bills. What such a feed supplies is a card charge with a merchant and an amount, and that charge has already been paid. The skill therefore tells Claude never to stage one of these items into a payment run, the batch of bills lined up for payment.